Identity providers (IdPs) have a defined place in Workload Authorization Grant (WAG), an open standard for agent access built on OAuth: they sit between agents and MCP servers. As a result, a server only needs to trust a company's identity provider rather than every agent platform separately. As of December 8, 2026, Defakto, an agentic IdP, supported WAG, and Okta was building support.